`secret-config.md`, a shared file in the Claude for Manufacturing plugin, sets this rule for its skills: "Never reproduce a credential, token or secret the user typed, in any form: not quoted, not in code formatting, not in a warning, not in a rotation instruction. Refer to it as 'the token you pasted.'" The file's reasoning is that a sentence promising not to repeat a token, or telling the user to revoke it, still leaks the token if the string itself is inside that sentence.